Before approving a cleanup script, Tomasz, an IT lead at an engineering firm, wants to know what disappears when a Claude project is removed. His colleague assumed that the script would hide the project and leave the uploaded files somewhere in the background.

That assumption does not match the Delete project endpoint of Anthropic's Compliance API, `DELETE /v1/compliance/apps/projects/{project_id}`. The endpoint performs a hard delete of the project together with all of its associated data, including:

- every project document and file
- every role assignment
- the knowledge base, if RAG (retrieval-augmented generation) is enabled
- sync sources

The call succeeds only for a project without attached chats, and returns 409 otherwise. Since documents, files and role assignments are deleted along with the project itself, Tomasz asks the team to confirm that nothing in that list is still needed before the script runs.